**How to install a connection or preset for @Claude (Claude in Slack)**

This procedure follows the `config-guide` skill of the claude-tag-troubleshoot plugin, a Claude Code plugin in the anthropics/claude-tag-plugins GitHub repository that helps admins set up and debug @Claude, the agent that answers when tagged in a connected chat surface.

*Before you start.* Check whether a preset exists for the service you are integrating. A preset is a one-click integration template in the admin UI, and the guide's advice is to use one whenever it is available for your service. A connection is an authenticated link to an external service. Both are installed through the same four steps.

1. Open claude.ai, go to admin settings, and open **Claude in Slack**.
2. Select the identity profile that should carry the integration.
3. Open **Connections** (or **Presets**) and add the one you need.
4. If you are prompted, complete the provider's consent flow.

Note the order of steps 2 and 3. The identity profile is chosen first, and the connection or preset is added after that. Step 4 is conditional and applies only when a prompt appears.

*After you finish.* The connection takes effect on the **next new session**. A Slack thread that was already under way keeps the configuration it was started with, so the new connection will not be usable there. To use what you just installed, start a fresh thread and tag `@Claude` in it.